**Delete File on Claude Platform on AWS**

On Claude Platform on AWS, the Delete File endpoint (beta API reference) is called at a regional `aws-external-anthropic` host. The curl request is signed with AWS SigV4 and includes a workspace ID header:

```bash
curl https://aws-external-anthropic.$AWS_REGION.api.aws/v1/files/$FILE_ID \
    -X DELETE \
    -H 'anthropic-version: 2026-10-21' \
    --aws-sigv4 "aws:amz:$AWS_REGION:aws-external-anthropic" \
    --user "$AWS_ACCESS_KEY_ID:$AWS_SECRET_ACCESS_KEY" \
    -H "x-amz-security-token: $AWS_SESSION_TOKEN" \
    -H "anthropic-workspace-id: $ANTHROPIC_AWS_WORKSPACE_ID"
```

`$FILE_ID` is the file to delete. The region appears twice, once in the host and once in the `--aws-sigv4` value.